**Lowered effort on a Claude API workload, one test case flipped to failing. Revert? And how big does the eval need to be?**

Don't decide yet. A single case flipping, in either direction, is never enough ground to keep or revert a cost change. Run more trials until the difference stands clear of run-to-run noise. The required size depends on the decision. For the final production cutover, the published bar is around fifty cases with at least five trials per configuration. For deciding on individual levers along the way (a lever being one cost-cutting change), a smaller project eval is acceptable provided you repeat the trials; about 20-30 real requests is enough for that purpose.